Dana runs a three-person advisory practice and spends her mornings copying figures between portfolio, planning and client-record systems. She wants one install that lets Claude work from those systems directly.

Claude for Financial Advisors, a plugin from Anthropic, gives financial advisors ready-to-run workflows for Claude Cowork. The workflows draw live data from the tools a firm already uses, by way of third-party connectors, which link Claude to outside systems. The plugin bundles the advisor skills, meaning the workflows themselves, and the connectors into a single install, so Dana does not assemble the pieces one by one. It is published in the GitHub repository anthropics/claude-for-financial-advisors and installs with two commands:

```
claude plugin marketplace add anthropics/claude-for-financial-advisors
claude plugin install claude-for-financial-advisors
```